**Which libraries a Kotlin MCP chatbot needs**

A Kotlin chatbot that talks to Model Context Protocol (MCP) servers and to Claude needs an SDK for each side. In the "Build an MCP client" tutorial, the MCP Kotlin SDK covers the first and the Anthropic Java SDK covers the second, joined by a Ktor client artifact and an SLF4J artifact. Before copying version numbers, look at https://github.com/modelcontextprotocol/kotlin-sdk/releases for the latest ones. With `mavenCentral()` as the repository in `build.gradle.kts`, the four coordinates are:

```kotlin
dependencies {
    implementation("io.modelcontextprotocol:kotlin-sdk:0.16.0")
    implementation("com.anthropic:anthropic-java:2.15.0")
    implementation("io.ktor:ktor-client-cio:3.2.3")
    implementation("org.slf4j:slf4j-simple:2.0.17")
}
```